**Sending `/compact` with `query()` in the TypeScript Claude Agent SDK**

`/compact` summarizes older messages, so in TypeScript you send it after an earlier `query()` has built history. The option `continue: true` carries on that same conversation. Completion shows up as a message with `type` `"system"` and `subtype` `"compact_boundary"`, whose `compact_metadata` holds `pre_tokens` and `trigger`.

```typescript
import { query } from "@anthropic-ai/claude-agent-sdk";

// An earlier query() has already built the history
for await (const message of query({
  prompt: "/compact",
  options: { continue: true, maxTurns: 1 }
})) {
  if (message.type === "system" && message.subtype === "compact_boundary") {
    console.log("Pre-compaction tokens:", message.compact_metadata.pre_tokens);
    console.log("Trigger:", message.compact_metadata.trigger);
  }
}
```